A first-year fourth-grade teacher opens a generated lesson on fractions and finds one line about trouble spots: "some students may struggle." It leaves him no better prepared for the morning.

Under the Pedagogy (`P`) criteria in the rubrics of Anthropic's k12-teacher-skills repository, that generic wording fails. The rubrics, developed with Learning Commons, include a commitment called anticipating struggle. It requires attention to *points of difficulty*, which cover three things: the patterns of difficulty, why they arise, and teacher moves for each.

The evals README explains the choice of term. Naming only "misconceptions" implies that students hold incorrect beliefs, so the criteria ask for points of difficulty more broadly. A lesson that passes would tell this teacher where students tend to get stuck, the reason behind it, and what he can do in each case.